`read_page` is a member (individual action) of the Claude Platform browser use tool whose result is text in which every element carries a reference. Called with the input `{"filter": "interactive"}`, it might yield:

```text
link "Documentation" [ref_1]
link "Getting started" [ref_2]
textbox "Search docs" [ref_3]
```

Claude can act on those references, so its next turn can click `ref_2` with no need to find the link in a screenshot first.